**Where is the real error behind a Helm hook failure?**

*Installing an MCP tunnel for Claude Enterprise. Helm only tells me a hook failed.*

The setup Job's log has it:

```bash
kubectl -n mcp-tunnel logs job/mcp-tunnel-setup
```

Look that message up among the setup errors and correct it. If the Job's pod never started, run `kubectl -n mcp-tunnel describe pod <pod>` and correct what it names. Then follow the procedure for running setup again, which says when `helm uninstall` is called for.

While cleaning up, leave the `mcp-tunnel` Secret and its namespace in place. The Secret can hold a certificate authority (CA) that is already on the tunnel. Swap in your own install name if it isn't `mcp-tunnel`.